**Troubleshooting: "I added `cache_control` and my Claude API call is no faster"**

*Symptom.* A content block is marked with `"cache_control": {"type": "ephemeral"}` to enable prompt caching, the Claude API feature for storing and reusing prompt context, but the measured time looks like that of an uncached request.

*Cause 1: the timed request created the cache.* The first call with `cache_control` gains nothing from the cache. It must still process all tokens, and it then stores them for later calls. In the Claude Cookbook prompt caching tutorial (August 14, 2024, Python, `claude-sonnet-4-5`), the non-cached call took 6.86 seconds and the cache-creating call took 5.96 seconds, which is similar timing. Send the request a second time and measure that one.

*Cause 2: the request did not read from the cache.* Check the usage stats before trusting a stopwatch. The field `cache_read_input_tokens` counts the tokens that were read from the cache, so it is the way to confirm a cache hit. With the Anthropic Python SDK, where `response` is the result of `client.messages.create(...)`:

```python
print(getattr(response.usage, "cache_read_input_tokens", 0))
```

*Cause 3: the reply is long.* Caching shortens only the time spent processing input. Generating the response takes as long as before, and a lengthy answer can hide the gain. For a speed test, ask for a short output, such as "What is the title of this book? Only output the title."

*What to expect.* The same tutorial stated that fully leveraging prompt caching can reduce latency by more than 2x and costs by up to 90%, with significant savings for repetitive tasks over detailed content such as a book.